**Q: Bluenote with Claude: any actual numbers on time saved?**

Anthropic's customer case study on Bluenote, a company that builds AI agents for life sciences organizations, gives two headline figures. The first concerns paperwork: Bluenote's Claude-powered agents accelerated the production of regulatory and compliance documents by 50-75%. The second concerns scientific work: the agents enabled scientists to parse complex protocols and execute their analyses 10x faster. The two numbers measure different tasks, so the 50-75% figure belongs to document production and the 10x figure belongs to protocol parsing and analysis.